# Code review: a programmatic tool calling loop in Python

This draft drives programmatic tool calling on the Claude API, where Claude writes a script that calls your tools from a code execution container. `send` makes the API request and `run_tool` executes the tool; both are application code.

```python
extra = {"cache_control": {"type": "ephemeral"}}
while True:
    m = send(tools=tools, messages=history, **extra)
    history.append({"role": "assistant", "content": m.content})
    results = [
        {"type": "tool_result", "tool_use_id": b.id, "content": run_tool(**b.input)}
        for b in m.content
        if b.type == "tool_use"
    ]
    if not results:
        break
    history.append({"role": "user", "content": results + reminder_blocks})
```

**The container is dropped.** A paused script can resume only in the container where it started. After each response, carry the ID into the next request:

```python
if m.container:
    extra["container"] = m.container.id
```

**The results share a message.** Collecting `tool_use` blocks is right, because a script's calls come back in that form just as direct calls do. Appending `reminder_blocks` is wrong: the `tool_result` blocks must be the entire user message.

**The exit is too eager.** A reply with no tool calls is not always the last one. The loop in the November 2026 Claude latency cookbook sends another request when `stop_reason` is `"pause_turn"` and stops in every other case:

```python
if results:
    history.append({"role": "user", "content": results})
elif m.stop_reason != "pause_turn":
    break
```

Appending each assistant reply to `history` first is correct and should stay.

**The cache setting is left over from direct calls.** In that cookbook's paginated-tool demo, only the direct-call version sent `cache_control={"type": "ephemeral"}`. Its scripted version began with an empty `extra`, since the pages flow to the script and the prompt does not grow, which leaves nothing to cache. Start from `extra = {}` here.